After tidying a configuration file, a retail chain's systems engineer finds that the inventory server has vanished from Claude on every device. She had removed the client ID and left the secret in place:

```json
"oauth": {
  "mode": "byo",
  "clientSecret": "<secret>"
}
```

In `managedMcpServers` for Claude Desktop on 3P (third-party), a bring-your-own-client `oauth` object without `clientId` may set only `scope`, `appendOfflineAccess` and `additionalRedirectReferrerHosts`. In that form the app registers a client automatically. With any other bring-your-own-client member, such as `clientSecret` or `authorizationServer`, and no `clientId`, the app drops the whole server entry.

She has two fixes. She can restore `clientId` from the identity provider's app registration, or she can remove the other members and let automatic registration take over.